A weekly agent job that was created with no cost limit can get one afterward, lose it, and get it again. Claude Managed Agents (beta) allows this for scheduled deployments, the objects that start sessions on a cron schedule, and here deployments do not follow the same update semantics as sessions. The field involved is `budget`: it can be set in the create call or in an update, an update with `budget: null` removes it, and a removed budget can be re-added at a later point.